Supporting tables that don't fit in the body of an initiation report still have a place: they go under an "Additional Tables" heading, alongside extended financial projections and detailed assumptions tables. That heading and a companion one, "Data Sources & References", make up the appendices on pages 41-50. Claude writes both during Phase E of Task 5, the report assembly task of the initiating-coverage skill, which ships in the equity-research plugin of Anthropic's anthropics/financial-services GitHub repository.